"Let end customers apply for zero data retention" is the separate process a company follows if Anthropic told it that its end customers (its own customers) apply to Anthropic directly for zero data retention (ZDR) on Claude. On Amazon Bedrock, such end customers are eligible only after Anthropic approves them. The company doesn't check eligibility itself in that case. It sends each end customer an enrollment link and checks for approval.